**Should per-folder Claude Code skills be checked into git? We don't have a monorepo, only one very large source tree, so I'm unsure the idea even applies to us.**

Commit them, and the idea does apply. Per-directory skills in Claude Code live in a `.claude/skills/` folder inside the directory they describe. Committing that folder alongside the area's code means anyone who clones the repository gets the skills.

Your layout only changes the unit you organize by. A monorepo can keep one set of skills per package, such as `packages/api/.claude/skills/`. A large single-tree codebase like yours keeps one set per subsystem, for example `src/db/.claude/skills/` for the database code. In both layouts a skill loads on demand when Claude determines it's relevant.